**`cargo add anthropic`**

`cargo add anthropic` brings Anthropic's Rust SDK for the Claude API into a Cargo project. The crate is named `anthropic`, it is published on crates.io, and the SDK is in beta. A second command supplies the async runtime by adding Tokio with two of its features, `macros` and `rt-multi-thread`, switched on. The full install is this pair:

```bash
cargo add anthropic
cargo add tokio --features macros,rt-multi-thread
```